How a client answers calls in a Claude Managed Agents (beta) session changes when that session has async tools. For sessions started by a cron schedule, the developer turns this on at the deployment, and every run's session then receives async tools. Doing so is the recommendation for new deployments. The setting is `async_tools`, passed to `client.beta.deployments.create` in the Python SDK as:

```python
async_tools={"type": "enabled"}
```